Encrypted advice is what to expect after an application on Claude Opus 4.8, 4.7, 4.6, or Claude Sonnet 5 switches to Claude Opus 5.6, and the advisor it names should be a supported one. Applications leaving Claude Sonnet 5.5 or 5.6 have a different job: find each Sonnet model set as an advisor or a fallback and swap it out. The advisor items matter if your Messages API requests use the advisor tool.